A C# application calling Claude through `bedrock-runtime` on Amazon Bedrock must get its region from the `AWS_REGION` environment variable, because the Anthropic package version used for this endpoint can't read the region out of the AWS configuration file. Any `Anthropic` package reference in the same project has to remain under version 13. AWS's client, `AWSSDK.Bedrock`, is needed as well to run Anthropic's model-listing example. The package behind these requirements is `Anthropic.Bedrock` at `0.14.1`:

```bash
dotnet add package Anthropic.Bedrock --version 0.14.1
```